**Q: I'm following an older example that sets `DisplayTitle` when creating a Skill and looks up versions by a timestamp. Neither works in my Anthropic Go SDK project. What are the names now?**

The example predates anthropic-sdk-go 1.68.0, released 2026-08-27, which changed these fields in the beta Skills service (`client.Beta.Skills`). On `BetaSkill`, the Skill object, `DisplayTitle` became `DisplayName` and `LatestVersion` became `LatestVersionID`. The `DisplayName` rename also applied to `BetaSkillNewParams`, so use that field when you create a Skill.

Version lookup changed too. A `BetaSkillVersion` became addressed by its `ID`, a value that starts with `skver_`, and the Unix-timestamp `Version` field was removed from the type.